`incidents.read` and `schedules.read` are examples of PagerDuty scopes, and they are specified at the moment a token is created. The token type that works this way is the OAuth-scoped token, according to the `pagerduty-api` skill of the claude-tag-plugins pagerduty plugin. It differs from a user token, which inherits the user's role, and from a read-only account token, which cannot mutate anything.